No code gets written for a new commerce agent until the developer has approved a summary of what will be built. That single message states which agent roles are involved, how the project is laid out, which shell and client it uses, how identity binds on each surface, and whether each backend method is live, sandbox, fixture, stub or absent. Sessions, posture, renderer modes, indexed v1 flows, gates, assumed defaults and the reference repository's tag or commit complete it. This approval is what Step 2b of the commerce-builder plugin's `/scaffold-commerce-agent` command (repository `anthropics/commerce-agents`) asks of Claude.